Three operations, two path templates and one tag make up the whole coverage table in `healthcare.md`, a rest-api reference file of the Zoom plugin in Anthropic's knowledge-work-plugins repository. The templates are `/clinical_notes/notes` and `/clinical_notes/notes/{noteId}`, and the single tag that groups every operation is `clinicalnotes`. These counts describe the Zoom Healthcare API as that partner-built Claude plugin inventories it.